The Skills Over MCP Working Group (WG) of the Model Context Protocol (MCP) project sets approval levels by type of decision. Technical design within scope is settled by WG consensus. Additive spec changes need WG consensus and then Core Maintainer approval. Breaking or fundamental spec changes need WG consensus, then Core Maintainer approval plus wider review.